After three evenings in the library, a criminal defense clinic student has pages of notes and one case he likes. He can't judge what he has missed, and he doesn't want to start over.

He can upload his work to the research-start skill in the legal-clinic plugin of Anthropic's claude-for-legal repository. Step 4 of the skill applies only when a student has already done some research and uploads it. Claude is told to read the material and identify what is covered and what is missing, under the heading "From your research so far:". The format has three parts:

- "You have:" summarizes what his research covers.
- "Gap:" names what the roadmap, the skill's list of research leads, suggests that he hasn't found yet.
- A `[VERIFY: ...]` flag tells him to run the case he cited through a citator, which verifies it is good law, because it may have been distinguished or limited.